**Why the organization's version wins a name clash in Claude Code**

Imagine a subagent that exists in your personal setup, in the project, and in what your organization provides, all under one name. Claude Code does not use them side by side; a single one takes effect. This holds for skills and MCP servers with matching names as well. The personal and project copies both yield to the copy that the organization has deployed through managed settings.